Raising output to a quality standard can be done by pairing two AI systems, one that produces content and one that critiques it, and looping between them until the standard is reached. Anthropic's "Building Effective AI Agents" guide says the gains from this are significant provided it is implemented properly, with the trade-off that token costs are higher. The guide's name for this kind of workflow is evaluator-optimizer.